**Doing a cleanup to delete every `budget_tokens` from our codebase, since it's deprecated. Are there models where that leaves us with no thinking at all?**

Yes, six. Extended thinking, the mode with a fixed `budget_tokens`, is deprecated, but it remains the only thinking type on some models. Claude Opus 4.5 and Claude Haiku 4.5 have no adaptive thinking, so they can't be switched over.

The same holds for Claude Sonnet 4.5, Claude Opus 4.1, Claude Opus 4, and Claude Sonnet 4, on platforms that still serve them; check their deprecation status if you depend on one. Keep the budget for requests to those six models. Claude Opus 4.6, Claude Sonnet 4.6, and Claude Mythos Preview support adaptive thinking, so the cleanup can proceed there.